Developers who want to watch Claude Code carry a real coding task from start to finish, and who plan to run it through Google Cloud's Vertex AI, are the audience for an on-demand technical webinar on Anthropic's claude.com site. Besides its live demonstrations, the session covers what Claude Code can do, the steps for setting it up on Vertex AI, and answers to some leading community questions on building with Claude there. Its title is "Ship Code Faster with Claude Code on Vertex AI".